**How do I pause one of my Managed Agents deployments through the API?**

Send a POST request to `/v1/deployments/{deployment_id}/pause` on the Claude API. This is the Pause Deployment endpoint, which belongs to the Claude Managed Agents beta. Its one path parameter, `deployment_id`, is a string holding the unique identifier of the deployment you want to pause. For a deployment whose ID is `depl_011CZkZcDH3vPqd7xnEfwTai`, the request line is:

```
POST /v1/deployments/depl_011CZkZcDH3vPqd7xnEfwTai/pause
```

Use the deployment's own ID here. A deployment is a configured instance of an agent and has a separate identifier from the agent it runs, so the `agent_` ID is not the value this path asks for.